The author of a puzzle-solving assistant for a programming contest site wants it to work problems out in its sandbox and leave the web alone. Her current fix is a sentence in the system prompt asking it not to look answers up.

Claude Managed Agents lets her switch those tools off in configuration. An agent, the stored definition of model, prompt and tools, can include an `agent_toolset_20260401` entry in its `tools` array. That entry takes a `default_config`, such as a permission policy of type `auto`, and a `configs` list of per-tool settings identified by `name`. Setting `enabled: false` on `web_fetch` and `web_search` turns off both web tools. In the TypeScript SDK:

```ts
const agent = await client.beta.agents.create({
  name: "Puzzle Solver",
  model: "claude-opus-5-6",
  system: "You solve programming puzzles.",
  tools: [
    {
      type: "agent_toolset_20260401",
      default_config: { permission_policy: { type: "auto" } },
      configs: [
        { name: "web_fetch", enabled: false },
        { name: "web_search", enabled: false },
      ],
    },
  ],
});
```